Keeping values out of the code accounts for two of seven recommendations: configuration belongs in CDK context variables, and API keys belong in Secrets Manager and are never hardcoded. Two more concern visibility, with Container Insights supplying detailed metrics and alarms watching resource utilization. The remaining three are Project/Environment tags on all resources, removal protection through the RETAIN policy for the production EFS file system and ECR image repository, and a CDK version pinned in `package.json`. Together they form the "Best Practices" list for the Claude Code Agent infrastructure in Anthropic's archived riv2025-long-horizon-coding-agent-demo repository.